Most schemas from an MCP server can be declared on a Claude Managed Agents (beta) agent unchanged, but one pattern needs rewriting first. When a generator such as Pydantic has moved parts of a tool's schema into `$defs`, those parts have to be written out in place, a step called inlining, before the tool is declared as a custom tool for a self-hosted sandbox worker to serve. The cause is a rule of the Managed Agents API: no position in `input_schema` may hold a reference keyword such as `$ref`.